Savings looked thin for an analytics assistant that writes SQL with the Claude API. The best model tier in its cost search failed the quality floor at low effort and passed only at higher effort, at a price close to that of the tier the team had set aside as too expensive.

This is the condition for the extension trigger, the one upward move in an eval-driven walk over model tiers and effort levels. When the top row's low-effort cell fails and its passing cells price near the extension tier above the grid, probe that tier's low-effort cell before stopping. Project its cost effort-matched: its token prices times a token profile measured at low effort.

The trigger matters for another reason. If the initial cost-plausibility screen wrongly excluded a tier, this probe is the only path that can recover it.